To reconstruct what an agent did during a run, a developer needs to see each step and the data behind it. For sessions on Claude Managed Agents, Anthropic supplies a visual timeline that can be scrubbed, with steps that can be opened individually to show their raw payloads, since every event is recorded. Any transcript can also be examined in depth through a debugging experience. Both the timeline view and the debugging tools are native to the Claude Developer Console.